**Applying a new effort level to the current reply or the next one**

To have Claude answer a fresh user message at a different effort level, put the effort-setting `system` message immediately behind that `user` turn. The following order makes the reply use `low`:

```json
[
  {"role": "user", "content": "Summarize the plan in one sentence."},
  {"role": "system", "content": [], "output_config": {"effort": "low"}}
]
```

Any other location, such as following an `assistant` turn, defers the change until the next `user` turn that brings new input. This position-based timing is how per-message effort works, in beta on the Claude API.